A data platform lead has three different reviews coming up: a Friday standup, a quarterly planning meeting, and a retrospective on one repository. She wants a usage summary that fits each one. The Receipts plugin for Claude Code, which reports on her own sessions, takes the time window or project as an argument:

```
/receipts            # last 30 days (default)
/receipts week       # last 7 days
/receipts quarter    # last 90 days
/receipts 14         # last 14 days
/receipts for myrepo # scope to one project
```

For the standup she runs `/receipts week`, and for planning she runs `/receipts quarter`. A plain number sets that many days, so a two-week sprint is `/receipts 14`. For the retrospective she uses the `/receipts for <project>` form with her repository's name.